**`CLAUDE_CODE_GIT_BASH_PATH` and Bash hooks in Claude Code on Windows**

`CLAUDE_CODE_GIT_BASH_PATH` is the setting to use when Git Bash is installed on Windows in a place where Claude Code doesn't find it. Without Git Bash, a shell-form hook that has no `shell` value runs in PowerShell, and a hook written for Bash can fail there. If Git Bash isn't on the machine at all, install Git for Windows from https://git-scm.com/downloads/win. After either fix, start a new session.